A documentation volunteer embeds a markdown README in a review page and sees raw hash marks, asterisks and backticks where headings, bold text and code should appear. The document-critique template in the playground plugin, from Anthropic's claude-plugins-official GitHub repository, handles markdown-style formatting line by line:

````javascript
// Skip ``` lines, wrap content in code-block-wrapper
if (line.startsWith('```')) {
  inCodeBlock = !inCodeBlock;
  // Open or close wrapper div
}

// Headers
if (line.startsWith('# ')) renderedLine = `<h1>...</h1>`;
if (line.startsWith('## ')) renderedLine = `<h2>...</h2>`;

// Inline formatting (outside code blocks)
renderedLine = renderedLine.replace(/`([^`]+)`/g, '<code>$1</code>');
renderedLine = renderedLine.replace(/\*\*([^*]+)\*\*/g, '<strong>$1</strong>');
````

A line starting with three backticks is skipped and toggles the `inCodeBlock` flag, which opens or closes a `code-block-wrapper` div. Lines starting with "# " become `h1` elements and lines starting with "## " become `h2` elements. Outside code blocks, two regex replacements turn backtick spans into `code` elements and double-asterisk text into `strong` elements.